The `license` field in a Claude Code plugin's `plugin.json` manifest has six common values, as listed in the plugin-dev plugin's manifest reference. `"MIT"` is permissive and a popular choice. `"Apache-2.0"` is permissive with a patent grant. `"GPL-3.0"` is copyleft. `"BSD-3-Clause"` is permissive. `"ISC"` is permissive and similar to MIT. `"UNLICENSED"` means proprietary, not open source.

```json
{
  "license": "Apache-2.0"
}
```